Ibrahim is writing a trace viewer plugin that displays what each Claude Code tool call returned, and he needs to know which fields to read.

In Claude Code's OpenTelemetry traces (beta), `OTEL_LOG_TOOL_CONTENT=1` enables a `tool.output` span event on the `claude_code.tool` span. Its `content` attribute holds the text Read returned or the text Write was asked to write. Its `output` attribute holds Bash's combined output, with stderr interleaved into stdout. For MCP tools, WebFetch and WebSearch (v2.1.283 or later), `output` is the result's text blocks joined by newlines, with an image or document replaced by a placeholder such as `[image]`.

Some attributes additionally need `OTEL_LOG_TOOL_DETAILS`: `diff` (the structured patch Edit applied), `file_path` (for Read, Edit and Write), `bash_command`, and `content` when the tool is Write. Ibrahim's plugin should treat those as optional.